Four Claude Managed Agents webhook types end in `.updated`, and each has its own trigger.

- `agent.updated`: a new agent version was published; an update that creates no version is silent.
- `environment.updated`: at least one field changed; a no-op update emits nothing.
- `session.updated`: session properties such as the name or configuration changed.
- `deployment.updated`: deployment properties changed, for example an edited schedule.

Memory stores are deliberately absent from this list, since `memory_store.updated` does not exist.